An agent begins at 1, and the count goes up whenever an update changes it. What the number means for a given item depends on the kind of list: a list of agents reports each agent's current one, whereas a list of one agent's versions has a different number on every item. The public beta Anthropic Terraform provider exposes this count as the `version` attribute in `items` of the `anthropic_beta_bedrock_agents` data source.

```
version (Number)
```